The Carta CRM plugin for Claude is search-only and limited to investors and deals, right?

No, it is broader on both counts. According to its listing in the Claude marketplace, the Carta CRM plugin supports four actions: searching, adding, updating and enriching records. Looking things up is therefore only one part of it, since the plugin can also create new entries and change existing ones. It covers six kinds of records in the Carta CRM, which are investors, companies, contacts, deals, notes and fundraisings. You carry out these actions conversationally, and the plugin handles them via the Carta CRM MCP Server.